**Retrieval Augmented Generation (RAG) with Claude**

Retrieval Augmented Generation, usually shortened to RAG, is a pattern that lets Claude draw on a body of documents when it writes a response. That body can be an internal knowledge base, a codebase, or any other corpus of documents. Enterprises increasingly build RAG applications to improve workflows in customer support, question answering over internal company documents, financial and legal analysis, and code generation, among other areas.